**Retrying when the failure is on Zoom's side**

Retrying is the advice for every server-side Zoom REST API failure in the Zoom plugin's `common-errors.md` (Anthropic's knowledge-work-plugins repository), but the manner differs. If the Zoom service is down, the developer checks status.zoom.us and tries again later; this is `503 Service Unavailable`. If a gateway error occurs, a retry after a delay is the listed action; this is `502 Bad Gateway`. If Zoom's server itself reports an error, the retry uses exponential backoff, and the status is `500 Internal Server Error`.